# Memo to a new teammate: 429s from Claude Managed Agents

You asked why our Claude Managed Agents client gives up after a few 429 responses, while our Messages API client can report a spend cap right away.

Both a rate limit and the monthly spend cap come back as 429 `rate_limit_error`. The Messages API separates them by adding `"details": { "error_code": "enforced_spend_limit_reached" }` to the `error` object of the spend-cap response, whose message opens with "You have reached your API usage limits". Managed Agents returns that 429 with no code. The `message` is then the only difference between the two causes, and our code must not match on it.

So we bound the attempts. A spend-cap 429 goes on failing until access resumes, and an unlimited loop would just repeat it.

Remember that the SDK already retries underneath us. Its default is two retries, three attempts altogether. We can change that with `max_retries` on the client (`maxRetries` in TypeScript), and `0` turns it off. An outer loop of four calls over a default client could send twelve requests.

For every failed attempt the SDK settles two questions:

1. **Try again?** An `x-should-retry` header of `true` or `false` decides. Without it, 429 is on the retry list, alongside 408, 409, 500 and above, timeouts, and connection errors. The Go SDK is narrower for some create methods.
2. **Wait how long?** A `retry-after` header sets the wait. Otherwise the SDK backs off exponentially, from 0.5 to 8 seconds.

If you write a raw HTTP script without the SDK, those duties become yours: respect both headers, back off, and stop at a fixed retry limit.